Musicians keep finding wrong rehearsal marks in parts that an orchestra library's batch check had passed as clean. The developer's fix so far re-examines only the parts the first pass flagged, which leaves the missed errors untouched.

A second-look review fits here. In a dynamic workflow run on Claude Managed Agents (beta), where the agent spreads work over many agents, the system prompt can ask for a reviewer on every item:

```text
In a run, use one agent per part. Then have a second agent review every part, not only the flagged ones, and look for what the first one missed. Anything that fails review is redone and reviewed again.
```

This suits reviews, audits, research, and jobs where the user stresses accuracy or completeness. It costs about one more agent per item, so it is left out when the job should be cheap or fast.